Step 4 of the Skill Creation Process in the plugin-dev plugin's skill-development skill is "Edit the Skill", and it applies to newly created and existing skills alike. It reminds the author that the skill is being made for another instance of Claude to use. The content should therefore concentrate on information that is beneficial and non-obvious to Claude, such as procedural knowledge, domain-specific details and reusable assets that help with the tasks.